Watching events come in one by one, while a stream from the Claude API is still live, takes a specific flag choice in the Anthropic CLI (`ant`). Remove `-r`, the raw-output flag, from the `stream` command if it is there, and set the output format to YAML with `--format yaml`. Before `ant` 2.17.0, a `stream` command run at a terminal with no `--format` opened the `explore` TUI. Programs reading a stream are a different case and should request `--format jsonl`.